`MaxListCost` is the property inside `Budget` that holds the amount of a Claude Managed Agents (beta) session budget in C#. It has an `Amount`, a string counted in cents, and a `Currency`. With `"USD"`, `"2500"` is $25.00 and `"500"` is $5. The budget goes in the create call, because a session can't be given one later.

```csharp
var session = await client.Beta.Sessions.Create(new()
{
    Agent = agent.ID,
    EnvironmentID = environment.ID,
    AsyncTools = new BetaManagedAgentsSessionAsyncToolsEnabledParams(),
    Budget = new() { MaxListCost = new() { Amount = "2500", Currency = "USD" } },
});
```